The `preserved-thinking-migration` subcommand, invoked as `/claude-api preserved-thinking-migration`, is a conditional follow-up in Claude API latency work. It is offered once, and only after reading the application's loop shows that something edits, trims or reorders earlier messages, `system` or `tools` between calls. The location of that code is reported along with the offer. When the loop changes nothing in earlier turns, the finding is stated and the subcommand is not called for.